**Design note: error handling for a Safety Cases API message reader**

This note describes how a tool that reads flagged messages through the Safety Cases API should react to each outcome. Each such request is a message read.

**Retry later on 429 and 503.** When the tool runs against Claude Platform on AWS or Claude Models on Google Cloud (Anthropic managed), it should also pace message reads so that they remain within their rate limit.

**Report 400 with its code.** The tool should display `error.details.error_code`, because the fix depends on it. `storage_bucket_unreadable` points to the bucket and `cmek_key_disabled` to the customer-managed key, each of which refused the read. `customer_storage_refusal_unattributed` means one of them refused and Anthropic can't say which, so the operator inspects both. After the fix, the read is retried, and a continuing error goes to the Anthropic account team.

**Request a new credential on 401.** The current one is invalid, expired, or revoked. On Claude Platform the replacement is an access token for flagged messages, and an old token left in `ANTHROPIC_AUTH_TOKEN` should be unset.

**Handle missing text.** A read can return with `details.content` set to `null`, and `details.model` can also be `null`, so the tool must tolerate both. The reason appears in `details.content_unavailable_reason.type`:

| Value | Meaning |
|---|---|
| `not_captured` | No copy was stored. |
| `stored_copy_unavailable` | Anthropic can't return the stored copy. |

For either value, the tool should direct the reviewer to the organization's own logs, which is the reason to log message IDs.